List Dreams (`GET /v1/dreams`), a beta endpoint of the Claude API, responds with an object containing two fields. `data` is an array of `BetaDream` objects holding the dreams on the current page, newest first. `next_page` is either a string cursor for fetching the following page or `null` when the current page is the last.